**`helm upgrade` on the server chart after a restore**

`helm upgrade` on the server chart starts the servers after you restore a self-hosted Claude Managed Agents database on Kubernetes. Run it on that chart only at this stage, because upgrading the sandbox chart starts sandboxes. If the command fails although the servers are ready, fix the failure before you continue. Autoscaling changes the picture: the usual `helm upgrade` doesn't start stopped servers in that case, and you follow the separate two-step procedure for autoscaled servers to start them.